**Which file holds what in a new suite**

Starting tests for a translation-glossary plugin in Claude Code, Arjun can't decide where the request, its settings, and the scoring rules should each go. He was about to pile everything into one YAML file.

New suites for `claude plugin eval` (Claude Code v2.1.269 or later) should use the layout that `claude plugin eval init` writes. Every case gets its own directory under `evals/`:

```text
evals/first-case/
├── prompt.md
├── graders/
│   ├── criteria.md
│   └── skill-fired.md
└── case.yaml
```

In `prompt.md`, the frontmatter carries the case fields and the body is the prompt. Each `.md` file in `graders/` is one pass/fail check, with its type and options in the frontmatter and its rubric or pattern in the body. The `case.yaml` file is optional in this layout and is used only for `context.*` fields, so Arjun can omit it until he needs those.